**Which requests carry the extra token?**

Before approving a rollout, Tomás, a security engineer at a game studio, wants a list of every place a workspace token will travel. The studio uses a Claude apps gateway (the self-hosted service that handles SSO sign-in and routes Claude Code to a model provider) with a proxy in front that checks an extra header.

The token comes from `customHeadersHelper`, a Claude Code settings key naming a script that prints the header. It needs Claude Code v2.1.341 or later. With the key configured for the gateway, Claude Code attaches the header on four occasions: signing in, renewing the sign-in, fetching settings, and calling a model.

Tomás adds one more recipient to his list. When a developer selects a cloud provider such as Amazon Bedrock, that provider receives the header as well, so the token doesn't stop at the studio's own proxy.